At a summer-camp registration service, an hourly script saves the `data` from one request for Claude organization events and ignores the rest of the response. In the busy season, the logged responses begin to show `has_more: true`.

On a window poll of the Compliance API Activity Feed, that value means the time window might contain more than one page of activities. There are two ways to respond. The first is paging within the window, passing the response's `last_id` as `after_id` and stopping when `has_more` is `false`:

```bash
curl --fail-with-body -sS -G \
  "https://api.anthropic.com/v1/compliance/activities" \
  -H "x-api-key: $ANTHROPIC_COMPLIANCE_ACCESS_KEY" \
  -H "anthropic-version: 2026-10-21" \
  --data-urlencode "created_at.gte=2026-04-20T07:00:00Z" \
  --data-urlencode "created_at.lt=2026-04-20T08:00:00Z" \
  --data-urlencode "limit=5000" \
  --data-urlencode "after_id=$LAST_ID"
```

The second is choosing a smaller time window, for example fifteen minutes instead of an hour. A page holds at most 5,000 activities, so raising `limit` past that is not an option.